# Worked example: a status mod for Claude Code 2.1.333

Consider an author writing a mod, an extension that talks to Claude Code through the `$` object. The mod should show the current permission mode on the notification bar and open a pane that returns a choice. Version 2.1.333 supplies the pieces.

**Getting the data.** The author looks in `$.state` under `plugin: "engine"`. The permission mode and rules are there, together with MCP servers, terminal focus and the loaded plugins. All of these values are read-only, so the mod can report the permission mode through them but cannot set it.

**Holding one line.** For display, the author turns to `$.ui.toast`, which gained the options `place`, `key` and `priority`. They let a mod keep a single line on the notification bar, replace it and later remove it. That suits a mode indicator whose text changes.

**Waiting on a pane.** To collect a choice, the mod calls `$.ui.open` with the new `wait`. The call resolves at the moment the pane closes, and the `value` given to `$.ui.close` comes back with it.

**Checking the result.** Suppose the mod adds a command with `$.command.register` and hooks `ui.key`, the event for keys pressed in the terminal. The author runs:

```bash
claude plugin validate
```

The output lists the name spelled at the `$.command.register` call, as it would for `$.tool.register` and `$.agent.register`. If the `ui.key` hook may take Enter in the prompt box, the validator lists the mod for that too.